# Code review: a skill cleanup script for Claude Platform on AWS

A teammate submitted a bash script meant to remove a skill on Claude Platform on AWS through Delete Skill, an endpoint in the Claude API's beta reference:

```bash
[ ${#SKILL_ID} -eq 32 ] || exit 1
curl https://aws-external-anthropic.$AWS_REGION.api.aws/v1/skills/$SKILL_ID \
    -X DELETE \
    -H 'anthropic-version: 2026-10-21' \
    -H "Authorization: Bearer $ANTHROPIC_API_KEY"
```

**Keep the method and path.** `DELETE` on `/v1/skills/{skill_id}` is the right call, and the AWS hostname is correct.

**Remove the length check.** `skill_id` is a string that uniquely identifies the skill, and both its format and its length may change over time. A fixed length test could reject a valid ID later.

**Replace the credentials.** A bearer API key is how the request to `api.anthropic.com` authenticates. On Claude Platform on AWS, the request is signed with SigV4, using an access key pair and a session token.

**Add the workspace header.** Delete Skill defines three optional headers: `anthropic-version` and `anthropic-workspace-id`, which are strings, and `anthropic-beta`, an array of AnthropicBeta values. The AWS form of the request sends `anthropic-workspace-id`, so the script should match it.

The revised script:

```bash
curl https://aws-external-anthropic.$AWS_REGION.api.aws/v1/skills/$SKILL_ID \
    -X DELETE \
    -H 'anthropic-version: 2026-10-21' \
    --aws-sigv4 "aws:amz:$AWS_REGION:aws-external-anthropic" \
    --user "$AWS_ACCESS_KEY_ID:$AWS_SECRET_ACCESS_KEY" \
    -H "x-amz-security-token: $AWS_SESSION_TOKEN" \
    -H "anthropic-workspace-id: $ANTHROPIC_AWS_WORKSPACE_ID"
```

Note that `$AWS_REGION` is used twice, in the hostname and in the `--aws-sigv4` argument.